**Before and after: what the second request does to a one-turn limit**

A chat application built on the Anthropic Python SDK sometimes knows something about the current reply only, for example that the reader is on call. A turn-scoped system message in the Claude Messages API handles this case: the model gets the instruction for one turn, and the message then remains in the history without consuming tokens. The feature is in beta.

**Before the user replies.** The instruction is the last entry, so the model receives it.

```python
client = anthropic.Anthropic()

messages = [
    {"role": "user", "content": "Draft a short status update on the database migration for the team channel."},
    {"role": "system", "clear_at": "next_user_message", "content": "The reader is on call: keep this reply under 50 words."},
]

response = client.beta.messages.create(
    model="claude-opus-5-6",
    max_tokens=4096,
    messages=messages,
    betas=["mid-conversation-system-clear-at-2026-08-21"],
)

for block in response.content:
    if block.type == "text":
        print(block.text)
```

**After the user replies.** The application appends the assistant's turn and the new user message, and leaves the system message exactly as it was.

```python
reply = "".join(b.text for b in response.content if b.type == "text")
messages.append({"role": "assistant", "content": reply})
messages.append({"role": "user", "content": "Now write the detailed version for the wiki."})
```

Sending this array with the same `betas` value produces a different view for the model. A `role: "user"` message now follows the reminder, so the reminder is cleared. It contributes no text and no input tokens on this request, and the same holds for the third request, the tenth, and all later ones. It is still an element of `messages` and should be resent verbatim. The assistant turn between the two is required, because a `user` message placed directly after the system message returns a 400 error.